**A partial stop for an S3 bucket**

Say your workspace should go on writing Sealed Safety Data to your Amazon S3 bucket but should quit placing Transcripts and Safety Cases there. One setting handles that, and the job ends with it. Deleting the storage destination and revoking Anthropic's access are off the table for as long as Sealed Safety Data keeps arriving. In the Claude Console, for Enterprise Frontier Safeguards (beta), the option is **Not copied to your storage**, found under **Safety Case and Transcript storage**.